Timing and folder trust separate the ways Claude Code sessions pick up plugin policy. An organization's managed settings are applied as a session starts, in the interactive terminal on any machine that receives them and in `-p` or CI runs, which install in the background. A repository's `.claude/settings.json` is treated key by key. Its list of plugins to enable, `enabledPlugins`, applies in interactive and in `-p` or CI sessions. Its marketplace registrations apply only where the folder is trusted, and those live under `extraKnownMarketplaces`.